**Why would a model ID and token that work fine for my Claude in Amazon Bedrock calls not work for Claude Managed Agents? It's all Bedrock, isn't it?**

Both are on Amazon Bedrock, but the SDK reaches them through different clients. Claude in Amazon Bedrock (`bedrock-mantle`) has one client, and the Claude Managed Agents beta uses another. Neither the bearer tokens nor the model IDs from Claude in Amazon Bedrock work with Claude Managed Agents.

Replace all three pieces. Create the Managed Agents client, which is `AnthropicBedrock()` in Python. Sign requests with an IAM role's credentials instead of a bearer token. Give the agent an inference profile ID as its model, such as `us.anthropic.claude-sonnet-5-5` in a US region.